**Will developers get a prompt before the hooks I add in the Enterprise Admin Console run on their laptops?**

They won't. In the JSON on the **Claude Code** page of the Enterprise Admin Console, `hooks` and `statusLine` are the settings that run commands on the developer's computer. Claude Code in the terminal treats both as managed settings, so the developer isn't asked first.

Check versions before you rely on them. Both settings need Claude Code 2.1.336 or later. An earlier version ignores `hooks` and `statusLine` and still uses your organization's connection, so a developer on an old version can keep working without your hooks running. A computer also has to accept your organization's commands before it applies either setting.